**What status code does a failed connection have in Go?**

*I want to add a `case` for connection failures to my `apierr.StatusCode` switch in the Claude API Go SDK. What number do I match on?*

There's no number to match, because such failures never reach that switch. `*anthropic.Error` represents non-2xx responses from the Claude API. Transport-level problems come back as other error types, for instance a `*url.Error` that wraps a `*net.OpError`. For those, `errors.As` returns false, so the place to handle them is the `else`:

```go
var apierr *anthropic.Error
if errors.As(err, &apierr) {
    // switch on apierr.StatusCode
} else {
    // transport-level error (*url.Error wrapping *net.OpError, etc.)
}
```

Network failures belong in the retryable category, along with 429s other than spend-cap ones and statuses of 500 and above.